Kwame is naming the two logins for his consultancy's Claude setup and has typed an internal joke as one label, assuming that only colleagues will read it.

He should pick a plain name. With split domains, one domain signs in through several identity providers (SSO applications), and their names are public. Whenever users at a domain can choose between two or more providers at sign-in, anyone who knows the domain can see the names, with no account needed. The feature is in beta for parent organizations enrolled in centralized management, on Enterprise plans and Claude Platform.

A second exposure comes with the option "Only people in its SCIM directory": anyone can type an email address on the sign-in page and tell whether it belongs to that directory. To rename a provider, Kwame opens its page and selects the pencil icon next to its name.